The nf-core/sarek output directory is laid out as follows in the version 3.7.1 reference of Anthropic's Bio-Research plugin:

```
results/
├── preprocessing/
│   └── recalibrated/           # Analysis-ready BAMs
│       └── *.recal.bam
├── variant_calling/
│   ├── haplotypecaller/        # Germline VCFs
│   ├── mutect2/                # Somatic VCFs (filtered)
│   └── strelka/
├── annotation/
│   └── snpeff/                 # Annotated VCFs
└── multiqc/
```

Analysis-ready BAMs end in `.recal.bam`. Germline VCFs come from HaplotypeCaller, filtered somatic VCFs come from Mutect2, and annotated VCFs sit under `annotation/snpeff/`. Folders for `strelka` and `multiqc` are created as well.